**One engineer, three months, one MCP server**

Three months and a single engineer were enough to build the whole Money Forward Cloud MCP Server, where MCP stands for Model Context Protocol. Claude Code carried out the engineer's plans and reviewed the code, filling the role that the engineer described as "my only colleague on the project." According to Anthropic's case study on Money Forward, the person who did this work alone was Staff Software Engineer Tamai Ayumi.